A high school debate coach has hours of recorded tournament rounds and wants a few brief highlights to show incoming students. She already uses Claude and wonders whether something there can cut long recordings down for her. The Claude marketplace has a plugin listing that fits: OpusClip, found at claude.com/marketplace/plugins/opusclip. Its tagline reads "Turn long videos into viral short clips." According to the listing, OpusClip turns long videos into ready-to-post short clips right inside Claude, so the coach would do the work in her Claude conversation. To get started, she opens the OpusClip page in the marketplace and selects "Add to Claude," a link that opens in a new tab.